**`stop_reason` event by event in a Claude stream**

`stop_reason`, the Claude Messages API field that explains why generation ended, behaves differently across the events of a streamed response:

- `message_start`, the initial event, has it set to `null`.
- `message_delta` provides the value.
- Every other event type omits it.

A client built on the Anthropic Python SDK therefore waits for an event whose `type` is `message_delta` and reads `event.delta.stop_reason`. Reading the field from the opening event gives no information about how the response will end.